The **Create key** button in the Claude Console starts the creation of a Developer API key, the secret that lets code call Claude through the Claude API. Sign in at platform.claude.com, or create an account if you have none, and open the API keys page at `platform.claude.com/keys/api-keys` to find the button. After you click it, the dialog may first offer other ways to connect. In that case, click **Somewhere else** to continue.